**Q: I've written prompts for a while. Anthropic's Prompt Engineering Interactive Tutorial is designed as a reference where you read chapters in any order, correct?**

No, it was designed as a sequence. The README says the course is intended to be worked through in chapter order and tells learners to begin at `01_Basic Prompt Structure`. There are 9 chapters, each made up of a lesson and a set of exercises, followed by an appendix of even more advanced methods. The chapters are grouped into Beginner, Intermediate and Advanced levels. Keep in mind that the course, in the GitHub repository anthropics/prompt-eng-interactive-tutorial, is no longer maintained because the models it was written for have been retired.